**My agent host was switched off for a week. When it resubscribes to MCP Events with its old cursor, I really don't want seven days of stale notifications dumped on it. Any way to cap that?**

Yes: send `maxAgeMs` along with the stale cursor. In the MCP Events extension (`io.modelcontextprotocol/events`, currently Beta), a client normally resumes from its stored cursor, the opaque, server-defined position in the event stream. Passing `maxAgeMs` bounds how far back that replay goes. A host that was offline for a week can then receive at most, say, the last five minutes of events, and skip the older backlog. Five minutes is only an example, since the client is the one that passes the value.